Screen-sharing a terminal during a livestreamed coding demo, the founder of a crossword-generator app exposes a Claude API key for a few seconds. She wants a copied key to be of little use to a stranger on another network.

IP allowlisting addresses this on Claude Platform. It allows covered requests, such as calls to the Messages API, to come only from specific IP ranges that the organization trusts. An attacker holding a leaked key then has a much harder time using it, which can prevent data leaks and makes charges for abusive use less likely.

The feature is in beta and is offered under your agreement with Anthropic, such as the Commercial Terms of Service and the Service Specific Terms. Settings and behavior can change during the beta. To enable it, an admin turns on the **IP allowlist** toggle on the Claude Console's Security page, adds ranges, and saves.